**Q: I've been assuming the Zoom Video SDK on Windows only gives you one blended audio track for the whole session. Is that right?**

No, the blended track is one of two options. The Raw Audio Capture example in the Zoom plugin (in Anthropic's knowledge-work-plugins repository) describes two audio capture modes in the Zoom Video SDK for Windows. Mixed audio combines all participants into a single stream. Per-user audio gives a separate stream for each participant. The example calls mixed audio best for recording an entire session and per-user audio best for transcription per speaker, and it notes that per-user audio requires special setup. Mixed audio arrives through `onMixedAudioRawDataReceived` and per-user audio through `onOneWayAudioRawDataReceived`.